A paralegal named Tomás keeps copying Outlook messages into Claude by hand. He looks through the app for a way to link his mailbox, finds none, and asks IT which extra program he should download.

There is nothing to download. What he wants is the local Microsoft 365 connector in Claude Desktop on 3P, a server that calls Microsoft Graph from the user's own device. That server ships as part of the Claude Desktop app, so the device needs no additional installation.

Tomás cannot switch it on himself, though. The connector activates only from managed configuration, and users have no way to add the server on their own. An administrator has to configure it and deploy it. After that, it appears on the **Plugins** page under **From your organization**, and selecting **Add** there starts sign-in.